**Review questions: what a model-graded RAG evaluation recorded about the Messages API**

The Claude Cookbook guide "Retrieval augmented generation" (July 2, 2024) tested answers about the Claude documentation of that time. Claude 3 Haiku generated the answers, and Claude 3.5 Sonnet judged each one against a reference answer.

**How many images could be sent at once?** Up to 20 per request in the Messages API, and up to 5 per turn in claude.ai. The generated answer left out the phrases "Messages API" and "per turn" but gave both numbers, and the judge passed it.

**Claude's response ends in a half-finished tool use block because it hit `max_tokens`. What next?** Raise `max_tokens` and retry the request. The generated answer said this in other words and was marked correct.

**Which content block deltas appear in a streaming response?** Text deltas use the `text` field, and input JSON deltas use the `partial_json` field. Each is an incremental piece of its content type, either text or JSON input. This answer passed as well.

**Why did reworded answers pass?** Claude 3.5 Sonnet graded on substance. Different wording, or added detail that did not conflict with the reference, was accepted. Answers failed when critical information was left out or when a step differed in substance from the reference.

**Did the run go without errors?** No. One question produced the log line "XML parsing error: mismatched tag", after which the evaluation carried on through the remaining questions.